A developer has been asked to automate a long inspection review and cannot decide how to split the work. One giant prompt seems unwieldy, so she looks for a working design that divides the job into stages.

AES, a global energy company, developed an AI-powered auditing system with Claude on Google Cloud to automate its internal safety audits. Anthropic's case study describes three layers of AI agents. First, document processing agents analyze audit documents and create tasks. Second, task breakdown agents simplify complex audit tasks. Third, report generation agents compile results and produce the final audit reports. Each layer has its own responsibility, running from the incoming documents to the finished report. For deployment and scaling, AES relies on Google Cloud's infrastructure. The developer can use this three-layer layout as a reference for how one company structured its audit automation.